# Worked Example: A Study Path from Tools to Agents

A developer taking the Claude with Amazon Bedrock course on Claude Academy wants to concentrate on tools, the Model Context Protocol (MCP) and agents. She plans three stages, following the course order.

**Stage one: "Tool use."** After the introductory lesson she studies tool functions and JSON Schema for tools. Three lessons then take a tool call step by step: handling tool use responses, running tool functions and sending tool results. She continues with multi-turn conversations with tools, adding multiple tools, batch tool use, structured data with tools and flexible tool extraction, and ends on the text editor tool. The quiz on tool use checks this stage.

**Stage two: "Model Context Protocol."** The section introduces MCP and MCP clients, then moves to project setup. She learns to define tools with MCP, meets the server inspector and implements a client. Resources get two lessons (defining and accessing them), and so do prompts (defining them and using them in the client). A review lesson and a quiz follow.

**Stage three: "Agents."** Here the lessons are Claude Code in action, enhancements with MCP servers, parallelizing Claude Code, automated debugging, Computer Use, how Computer Use works, and qualities of agents.

Her three stages include only two section quizzes, because "Agents" has none of its own. The course has 8 quizzes in total: seven section quizzes, running from working with the API through Model Context Protocol, and a final assessment quiz. The completion badge comes after that final assessment.